The operations manager of a design agency has just moved twelve developers onto Claude for Teams. Several of them work in Claude Code all day, and she wants a ceiling on what the agency can spend. She has been hunting through the terminal tool for a place to type a maximum.

She should look at claude.ai instead. On Claude for Teams and Enterprise plans, Claude Code spend is managed there. Spend limits are set under **Organization settings > Usage**, at this address:

```text
https://claude.ai/admin-settings/usage
```

How a limit works depends on the plan. The Claude Help Center has one article for Team and seat-based Enterprise plans and a separate one for usage-based Enterprise plans, so she reads the Team article before choosing an amount.